A developer who needs to open, sustain and recover a WebSocket connection to Zoom can find JavaScript examples for each of those jobs in a Claude plugin on GitHub. That plugin is the Zoom plugin, built for planning, building and debugging Zoom integrations and kept at `partner-built/zoom-plugin` in the anthropics/knowledge-work-plugins repository. Within its websockets skill, the detailed guide is the reference file `connection.md`, whose heading reads "WebSockets - Connection Management".